**Can a Claude Code mod test load more than one mod? I don't want to build a whole second plugin folder.**

It can, and you write the extra mods inline. In the `claude-code/testing` kit, `test` accepts an options object between the test's name and its body. That object's `plugins` array lists the additional mods, and each one needs a `name` and a `register` function:

```typescript
const reader = {
  name: 'reader',
  register(on) {
    on('tool.call', async ($, e, next) => {
      return { result: 'reader answered' }
    })
  },
}

test('name', { plugins: [reader] }, async ($, on) => {
  // fire events and check the results
})
```

Inside `register`, the inline mod attaches its hooks with `on`. This is how you give a policy mod, one that can refuse other mods before they load, a second mod to allow or refuse.